Marcus streams Claude API responses into a travel-booking interface. Ordinary text flows onto the screen, but when Claude calls his flight-search tool the stream seems to stall, and his JSON parser fails on each fragment. He suspects a network fault. The behavior matches how the two kinds of streamed deltas (incremental updates) differ, as described in the evaluation of the Claude Cookbook guide "Retrieval augmented generation" (July 2, 2024). Text deltas contain direct text updates. `tool_use` deltas contain partial JSON strings, so a single fragment is only part of the tool's JSON input. There may also be delays between `tool_use` streaming events, because the model emits one complete key-value pair at a time. Marcus should handle the two delta types separately, treat the JSON pieces as incomplete, and allow for pauses during tool input.